**Q: Okay, so I swapped the underscore in our MCP tunnel route for a hyphen like I was told to. I figured the existing connector in claude.ai would follow the rename by itself. Is there anything left to do?**

Two steps remain. In a Claude Enterprise MCP tunnel, the connector URL's subdomain has to match a route name, so renaming `team_wiki` to `team-wiki` changes the URL. First, apply the configuration change to your install. Second, add the connector again using the new URL; a request for a name the install doesn't know never reaches the proxy. On Docker Compose, the name must also be under `servers` in `config/tunnel-client.yaml`. If yours is a research preview tunnel, these instructions hold on release 3.0.0 or later.